A first-year graduate student has installed Anthropic's Bio-Research plugin and wants help removing technical differences between her sequencing runs. She isn't sure what wording will bring the right guidance into play. The plugin's scvi-tools skill, which covers deep learning for single-cell analysis, lists trigger terms in its description: mentions that signal the skill applies. The model and method names are scVI, scANVI, totalVI, PeakVI, MultiVI, DestVI, veloVI, sysVI and scArches. The general terms are variational autoencoder, VAE, batch correction, data integration, multi-modal, CITE-seq, multiome, reference mapping and latent space.

Because the list includes task words as well as model names, she doesn't need to know a model in advance. Her problem is called batch correction, so a request that mentions batch correction or data integration matches the skill's triggers, as does one that names scVI directly.